**Handler runs as a non-root service account. Any filesystem prep?**

*Ops question. We're provisioning a host for a webhook-triggered Claude Managed Agents self-hosted worker (beta) under an unprivileged user. What must exist before first start?*

The worker's working directory. Anthropic's samples use `/workspace`, set in Python through `client.beta.environments.work.worker(workdir="/workspace")`. Create that directory on the host where the handler runs, and grant write access to the account that runs the handler. Do both during provisioning, before the handler is launched.

Developers testing on macOS hit a wrinkle: the root volume is read-only, so `mkdir` can't make `/workspace`. They should create `~/workspace` and supply the full path printed by `echo ~/workspace`, since the SDK doesn't expand `~`.